# Troubleshooting: `POST /v1/messages/batches` returns an error

**Symptom.** A call to the Claude API's Create a Message Batch endpoint, which submits many Messages API requests at once, comes back with status 400, 403 or 429 instead of a batch object.

**Where to look.** Read `error.details.error_code` in the response body. That field holds the code for errors specific to this endpoint. The endpoint can also return the general HTTP errors that any API method can return, so a failure does not always match one of the codes below.

| HTTP status | `error.details.error_code` |
|---|---|
| 400 | `claude_code_key_creator_not_member` |
| 400 | `cmek_key_disabled` |
| 400 | `organization_on_hold` |
| 400 | `workspace_human_review_disabled` |
| 403 | `linked_billing_required` |
| 429 | `enforced_spend_limit_reached` |

Four of the six codes share status 400, so the status alone cannot tell them apart. The other two each have a status of their own among the endpoint's codes: `linked_billing_required` arrives with 403, and `enforced_spend_limit_reached` arrives with 429.

**If the code is `workspace_human_review_disabled`.** The Workspace that the request belongs to has Human Review turned off, and creating a Message Batch is not available there. Send the request from a Workspace that has Human Review on.

**If no listed code matches.** Treat the response as one of the general HTTP errors, and keep the status and the full body for diagnosis.